# Four ways to change or stop a Sentry triage deployment, compared

After the Sentry triage quickstart (`anthropics/claude-quickstarts`) is deployed, a cron-scheduled Claude Managed Agents deployment starts sessions by itself. The operations that alter it differ in reach and in whether they can be undone.

| Operation | Effect | Afterwards |
|---|---|---|
| Edit `agents/sentry-triage.md`, re-run `./agents/setup.sh` | Publishes the new prompt or model and re-pins the deployment | Scheduled runs use the new agent version |
| `pause` | Stops future scheduled triggers; in-flight sessions keep running and manual runs still work | `unpause` resumes from the next occurrence, and missed runs are not backfilled |
| `archive` | Terminal | It cannot be resumed |
| `uv run python teardown.py` | Archives the deployment and everything in `claude-lock.json` | `./agents/setup.sh` and `deploy.py` start from scratch |

Teardown reverses what setup built. `deploy.py` read three IDs from `claude-lock.json`, created the deployment and appended `CLAUDE_DEPLOYMENT_ID` to `.env`; `teardown.py` removes that deployment ID from `.env` and deletes the lockfile. The vault's Sentry credential goes along with the other resources. If teardown fails partway, fix the cause and run it again. Skipping teardown leaves the schedule running.

Changes made in the Console are a separate matter. When a resource recorded in `claude-lock.json` was changed, archived or deleted there, `ant apply` prints `refusing to apply`, and its plan says which resource and why. Passing `--force` either overwrites the Console edit or creates a replacement resource.

For a temporary halt during which you still want to trigger `uv run python run_now.py` by hand and collect `TRIAGE_REPORT.md` in `reports/<session_id>/`, `pause` is the operation that fits.